**Worked example: a React team moves from Azure AD B2C using the Descope plugin**

Consider a hypothetical team whose React application uses Azure AD B2C (Azure Active Directory B2C) and who are thinking about switching to Descope. They add the Descope plugin from the Claude marketplace. Its listing shows the Verified developer tier, which tells them that Anthropic has verified the identity of the plugin's developer.

**Evaluating and migrating.** The technical lead asks what moving to Descope would involve. That question fits `azure-ad-b2c-to-descope`, the skill for any question about migrating from Azure AD B2C to Descope. When a developer later takes on the migration itself, the same skill still applies, because it is written for leads evaluating the move and for developers doing it.

**Building custom screens.** Next, the team wants its own React UI on top of a Descope flow, an approach called "Bring Your Own Screen" (BYOS). The matching skill is `descope-byos-builder`, which reads the flow JSON. This team has not connected the Descope MCP (Model Context Protocol) Server, so the skill reads the JSON from Console exports. Had the server been connected, the skill would have read the flow through it.

**Reviewing the result.** Finally, a developer invokes the review skill:

```
/auth-review
```

This calls `auth-review`, a static security review for authentication and authorization vulnerabilities. Asking to audit auth, review access control, find identity breaches or hunt for IDOR (insecure direct object reference) flaws would suit the skill as well.